**A colleague keeps saying "self-hosted Managed Agents" and I keep saying "self-hosted sandbox." Are we talking about the same thing?**

You're describing two different setups. A self-hosted sandbox moves only the agent's workspace for commands and files onto your infrastructure, while Anthropic operates the Managed Agents service. With self-hosted Claude Managed Agents, you run the whole service, not just the sandboxes, and agents, sessions, and session history are stored on your own infrastructure.

Even then, by default every model request still sends the conversation history and tool results to Anthropic. Claude Managed Agents is in beta, and to request access to the fully self-hosted option you contact your Anthropic account team.